An accountant has been saving a free usage refill in Claude for the busy days at the end of the month. He put a guess at its deadline on a sticky note and now worries that the guess is wrong.

The refill is a limit reset, an offer that Claude gives occasionally to eligible plans, and it may not last until he needs it. An unused reset expires on the day and time listed on the offer. When a reset has an expiry, Claude shows the expiry date in Settings > Usage, so that page should replace the sticky note. If the date falls before his month-end rush, he can use the reset earlier with "Reset for free," because reaching a limit first isn't required. Once used, it can't be undone.